**SDK helpers and the order of their schema rewrites**

SDK helpers for Claude structured outputs, the feature that makes a response follow a JSON schema, mostly adapt a schema with unsupported features before sending it. The sequence is fixed:

1. Unsupported constraints are taken out.
2. Each removed constraint is written into its field's description.
3. Every object gets `additionalProperties: false`.
4. String formats are reduced to the supported list.

A fifth step compares the response with the original schema and all its constraints, but only helpers that validate responses perform it. The Java SDK does no rewriting and rejects unsupported constraints instead.